**`limit` on the Files API list endpoint**

`limit` caps how many files one list request to the Claude Files API returns. Its default is 20 and its maximum is 1,000. Files are ordered newest first. To continue past one page, take the `next_page` cursor from the response and send it back as the `page` parameter. In the Python SDK, the call below returns the first page, and the SDK provides auto-pagination helpers for the rest.

```python
client = anthropic.Anthropic()
files = client.files.list()
print(files)
```